The file is in the right folder and its settings block opens and closes properly, yet Hassan, a data analyst building a Claude Code slash command for his weekly reports, wonders whether the values he typed inside that block make sense.

Structure checks don't answer that. Level 2 of `testing-strategies.md`, frontmatter field validation, does. The guide is a reference in the command-development skill of the plugin-dev plugin, in Anthropic's claude-plugins-official repository. Frontmatter is the YAML block between `---` markers at the top of a command file, and Level 2 tests three things about it: that field types are correct, that values fall in valid ranges, and that required fields, if there are any, are present.

The guide's example script for this level, `validate-frontmatter.sh`, extracts the frontmatter and then examines the `model`, `allowed-tools` and `description` fields whenever they appear.